Routes in a Claude Enterprise MCP tunnel, along which your proxy forwards requests to MCP servers, can be called by Claude on behalf of any member of the organization. The tunnel also doesn't authenticate to the servers behind it. An organization that wants only some members using a given MCP server has to restrict access on that server itself.